Imagine an app configured for ES256, with no algorithm switch in progress, that receives a Claude sign-in ID token whose header says RS256. Code verifying the signature manually rejects it, because only the configured algorithm is allowed; accepting both ES256 and RS256 is reserved for a switch. In the Sign in with Claude beta, the value to compare `alg` against appears in the Claude Console, on the app's **Settings** tab, as **ID token signing algorithm**.